# Case study: four ways conversations and data got deleted in Claude Desktop v20.10192.0 (3P)

A help desk supporting a third-party (3P) deployment received four tickets about deletion. Each traced back to Claude Desktop v20.10192.0 (2026-12-29).

**Ticket 1: new conversations ignore the chat retention period.** The laptop had been set up with the older Windows installer (.exe). The release brought tasks, without a shell, to such installs, and new conversations there were tasks. Their deletion followed `taskSessionRetentionDays`, so the value of `chatSessionRetentionDays` wasn't the one that counted.

**Ticket 2: a chat vanished after the app closed.** The administrator had set `incognitoChatsEnabled`, off by default, to `true`, and the user had started an incognito chat. On the user's computer, Claude deleted those chats on quitting or, following a crash, on the next start. They never entered history, memory, search, or the organization's telemetry, although the model provider did get what was sent.

**Ticket 3: a bulk delete included an unrelated chat.** The user had searched Recents for "5 %" and pressed "Select all". After the release, that button took fewer near matches, yet it could still take some, with "§ 6" being another example. The list needed a check before deletion.

**Ticket 4: a returned laptop had been cleaned with the old script.** The device once had an .exe install that was later removed. The updated `Remove-ClaudeUserData.ps1`, the script for returned Windows devices, also deleted third-party data in that situation, plus data that Claude Setup had put aside. The technician fetched the new script and ran it again.